**Reads of a Managed Agents agent and update checks**

A read of an agent in Claude Managed Agents can hold fields and defaults that you never sent. It therefore may not match the configuration that you wrote, even when nothing needs changing. To tell whether the agent needs an update, compare only the fields that you set yourself, for example a custom tool's `name`, `description`, `input_schema` and `permission_policy` if those are the ones you sent.